# Decision Guide: What to Research for Each Meeting in a Weekly Prep Brief

The `weekly-prep-brief` skill in the Common Room plugin gives Claude rules for researching a rep's upcoming external calls. The questions below set out those rules.

**Has the user confirmed the meeting list?** If not, research waits. The skill has Claude display each meeting's company, day, time and attendees, and then ask whether something is missing or should be left out.

**What does every confirmed meeting get?** Two kinds of research apply, run in parallel where possible. The account-research skill builds an account snapshot, and the contact-research skill builds a profile of each external attendee.

**Is the account high priority?** The skill counts an account as high priority when it is large, has an open opportunity or carries renewal risk. Such accounts are researched at full depth. A lower-priority meeting or a short one receives 3–4 bullets.

**What has happened lately at the company?** A recency check follows for each company, and it ranks second to the Common Room data. Claude is told to search `"[company name]" news` for the last 7 days.

**Is an executive attending?** If so, the check also includes a search on that person's name for recent posts or interviews.

**Is a finding worth including?** Only noteworthy results belong in the brief. The skill names funding, leadership changes and major press as the kinds that qualify.